**`SDKSessionInfo.fileSize`**

`fileSize` is a field of `SDKSessionInfo`, the session metadata type that `listSessions()` and `getSessionInfo()` return in the TypeScript Agent SDK. It reports the size of the session file in bytes. The field is typed `number | undefined` because it is only populated for local JSONL storage. In other cases its value is `undefined`, so code should test for that before using the number.

```typescript
import { listSessions } from "@anthropic-ai/claude-agent-sdk";

for (const s of await listSessions({ limit: 10 })) {
  if (s.fileSize !== undefined) console.log(s.sessionId, s.fileSize);
}
```